**Claude Desktop 7.37095.0 `.pkg` for macOS**

The `.pkg` of Claude Desktop 7.37095.0 or later is the installer to deploy on Macs whose users have standard accounts. With it, updates to the app install with no administrator prompt. Both the format and the version matter when an organization distributes Claude Desktop through MDM: choose the `.pkg`, and make sure it's no older than 7.37095.0.